Collectors use a wine-cellar tracker, built with the Ruby SDK, to talk through their bottles in conversations that they revisit all season. While preparing for Claude Opus 5.6, the developer rewrites the standing instructions and cleans up two tool definitions. She intends to push both edits to every user at once.

Any Claude Opus 5.6 migration step that changes the system prompt or the tool definitions should be applied in new conversations. In the Messages API those fields are `system` and `tools`. Ruby spells the first one `system_`, and C# and Go use `System` and `Tools`.

She should therefore send the revised `system_` and `tools` values when a collector starts a fresh conversation. Applying the change to a conversation that is already running has a possible cost: she might need to drop the blocks that fail. The rule covers every starting model.